**Will backoff clear `enforced_spend_limit_reached`?**

*It's a 429, so our client treats it like any other and retries with exponential delay. Hours later, our linked billing calls to the Claude API still fail.*

Retrying won't clear this one. In linked billing (beta), 429 `enforced_spend_limit_reached` means that your organization has reached the monthly spend cap of its usage tier. Sending the request again doesn't help, and neither does resending it as a request that you pay for. You have two ways forward: request a higher monthly spend cap for your organization, or wait until the next month begins in UTC. Take this code out of your retry loop and route it to whoever manages your organization's spend cap.